**Cleanup code that works on other threads fails on these**

A routine that tidies a Claude Managed Agents session (beta) by stopping or archiving individual threads has to leave some of them alone. Stopping them by ID isn't available, and an archive request during an open run returns 400 with `error.details.error_code: "workflow_run_open"`, unless the server has already archived the thread. They also don't need clearing to stay under the child-thread limit, which doesn't apply to them. These are the threads of a workflow run, the execution of an agent-written program.